**Q: Flags override the stdin body in `ant`, so I can keep `model` in my YAML and override it with `--model` per run, correct?**

Don't rely on that. In Anthropic's `ant` CLI, the rule that a flag beats the stdin body covers top-level scalar and array fields. Object fields are different, and `model` on the beta command `beta:agents create` is one of them. When an object is set in both places, which side wins can depend on the `ant` version.

Choose one location. To vary the model per run, leave it out of the body and use only the flag:

```sh
ant beta:agents create --model '{id: claude-sonnet-5-6}' <<'YAML'
name: Researcher
YAML
```

Otherwise set `model` in the body and drop `--model`.